**When identity providers are managed at admin.claude.com**

Before changing the identity provider of a Claude or Claude Console organization, check whether the work belongs in that organization's own settings at all. For some organizations, identity providers, SSO (single sign-on) certificates, and verified domains are managed at admin.claude.com instead, by the Owners and Admins of the parent organization. This arrangement holds when the parent organization is enrolled in Centralized Management.